**I'm new to dynamic workflows in Claude Code. I figured the orchestration is hidden inside the model and disappears when the run ends. Is that right?**

That's a misunderstanding. In a Claude Code dynamic workflow, Claude writes a JavaScript orchestration script for your task, and that script is a file. You can read it to see how the subagents are arranged and to spot patterns such as fan-out and adversarial verification. You can edit it, save it, and re-run it. This is one of the reasons to pick a workflow at all: it is worth choosing when the orchestration itself is something you want to keep.